**Glossary: terms for OAuth sign-in over an MCP tunnel in Claude Enterprise**

**Route.** A named entry in the tunnel proxy's configuration that maps to an internal address, such as `auth: https://sso.example.corp:8443`. A route to an authorization server (your identity provider) is required by both OAuth methods below, and it needs no connector of its own.

**Tunnel hostname.** The route's name joined to the tunnel domain from the tunnel's page in claude.ai. For the route `auth`, an example is `https://auth.abc123.tunnel.anthropic.com`. The URL carries no port. Claude is the only caller it accepts, so a browser can't load it.

**Metadata documents.** The two places where Claude finds sign-in URLs by default. One is the authorization server's metadata, usually at `/.well-known/oauth-authorization-server` or `/.well-known/openid-configuration`. The other is the MCP server's `/.well-known/oauth-protected-resource`.

**Claude's calls.** The requests that Claude makes itself during sign-in: to the metadata, to the token endpoint, and to any dynamic client registration endpoint. Each target must be public or on a tunnel hostname.

**Tunnel OAuth configuration.** One of two alternative methods. A connector setting holds the URLs, and the metadata documents are not edited.

**Split metadata.** The other method. The documents name one hostname for browsers and a tunnel hostname for Claude. You complete one method, not both.

**Claude's OAuth client.** The client that Claude offers, which uses a Client ID Metadata Document.

**Your own OAuth client.** A client that you register when the authorization server supports neither Claude's client nor dynamic client registration. Its callback URL is `https://claude.ai/api/mcp/auth_callback`, and you record its client ID.

**`upstream` settings.** Proxy settings that every route shares, found under `gateway.config` in chart values or in `config/mcp-proxy.yaml` on Docker Compose. A dot marks nesting, so `upstream.tls.ca_file` is `ca_file` inside `tls` inside `upstream`. Edit the existing `upstream` key and keep what other servers need.